Most users of some products already hold their own Claude organization on Claude Platform. Such users could cover the Claude calls they make in the product from that organization, instead of the product's developer carrying the cost. That arrangement is open only to a developer whose own organization settles with Anthropic directly, through invoiced billing or prepaid credits. The Claude API feature that provides it, currently in beta, is called Linked billing.